**Do I have to write my own DOM code to apply Claude's theme to an MCP App, or does the SDK handle it?**

The `@modelcontextprotocol/ext-apps` SDK has three helpers that do the DOM work, one for each theming field in the `hostContext` object that Claude sends on connect:

- `applyDocumentTheme(theme)` sets `<html data-theme>` and the root `color-scheme`, so `[data-theme="dark"]` selectors and `light-dark()` values resolve correctly.
- `applyHostStyleVariables(variables)` writes every entry of `styles.variables` onto `:root` as a CSS custom property.
- `applyHostFonts(fontCss)` injects the host's `@font-face` rules once.

Even with `applyDocumentTheme`, keep `<meta name="color-scheme" content="light dark" />` in the head for the first paint. `applyHostFonts` also needs `https://assets.claude.ai` in your resource's `_meta.ui.csp.resourceDomains`.